**Which server-managed settings needed approval after September 3, 2026**

Hooks, shell-command settings, sandbox settings and unsafe `env` settings continued to require approval when delivered through server-managed settings in Claude Code 2.1.260, released on September 3, 2026. One item stopped bringing up the security approval dialog in that version. It was the managed CLAUDE.md, whose key in server-managed settings is `claudeMd`.